**The Admin API is listed as available, but Admin API keys aren't. Isn't that a contradiction?**

It isn't, because the API and the credential are separate things. On Claude Models on Google Cloud (Anthropic managed), the Claude API that Anthropic runs and you reach through your Google Cloud project, you can manage workspaces through the Admin API or in the Claude Console. What's missing is key-based authentication: API keys aren't supported, and Admin API keys are included in that exclusion.

Authenticate with Google Cloud credentials instead, for workspace administration as well as for ordinary API calls. Send the workspace calls to the base URL without the workspace.